# Worked example: three servers, three conversions

A Messages API request written for the deprecated `mcp-client-2025-04-04` version of the MCP connector (Claude Platform's beta feature for reaching remote Model Context Protocol servers without an MCP client) connects three servers. That version kept tool settings in a `tool_configuration` object inside each server entry.

```json
{
  "mcp_servers": [
    {"type": "url", "url": "https://docs.example.com/sse", "name": "docs"},
    {"type": "url", "url": "https://billing.example.com/sse", "name": "billing",
     "tool_configuration": {"enabled": false}},
    {"type": "url", "url": "https://crm.example.com/sse", "name": "crm",
     "authorization_token": "YOUR_TOKEN",
     "tool_configuration": {"enabled": true, "allowed_tools": ["find_contact"]}}
  ]
}
```

The migration target is the `mcp-client-2025-11-20` beta header. In that format a server entry carries only connection details such as `type`, `url`, `name` and `authorization_token`. Tool settings move to the `tools` array as MCPToolset objects, each with `"type": "mcp_toolset"` and an `mcp_server_name` equal to the server's `name`.

**`docs`** had no `tool_configuration`, which meant all tools were enabled. Its MCPToolset needs neither `default_config` nor `configs`.

**`billing`** had `enabled: false`. The replacement for that boolean is `default_config.enabled`, so the value carries over unchanged.

**`crm`** had an `allowed_tools` array. This one becomes the allowlist pattern: `default_config.enabled` is `false`, even though the old `enabled` was `true`, and each allowed tool is switched on by name in `configs`.

```json
{
  "mcp_servers": [
    {"type": "url", "url": "https://docs.example.com/sse", "name": "docs"},
    {"type": "url", "url": "https://billing.example.com/sse", "name": "billing"},
    {"type": "url", "url": "https://crm.example.com/sse", "name": "crm",
     "authorization_token": "YOUR_TOKEN"}
  ],
  "tools": [
    {"type": "mcp_toolset", "mcp_server_name": "docs"},
    {"type": "mcp_toolset", "mcp_server_name": "billing",
     "default_config": {"enabled": false}},
    {"type": "mcp_toolset", "mcp_server_name": "crm",
     "default_config": {"enabled": false},
     "configs": {"find_contact": {"enabled": true}}}
  ]
}
```